Within the Claude Fable and Claude Mythos lines, which version is cheapest per token? The 5.1 and 5 versions charge $10 input, $50 output, $12.50 and $20 for 5-minute and 1-hour cache writes, and $0.25 (5.1) or $1 (5) for cache hits per million tokens. A lower price exists for each item: $8, $40, $10, $16 and $0.20. Those lower rates belong to Claude Fable 5.2 and to Claude Mythos 5.2, which is a limited-availability model.